Did the rejected call wipe the channel's configuration? A developer at a landscaping franchise asks this after resending an "add Claude" request, with a bad value, to a Slack channel that Claude joined long ago.

It did not. In the Claude Tag API, which is in beta and available only to Claude Enterprise organizations, a setup request on a channel that's already set up works like an update. After a refusal, the channel keeps what it stored, apart from the reply mode exception after a `409`. The request also returns an update's errors, so a handler that matches only channel setup codes such as `slack_channel_set_up_settings_refused` needs to cover update errors as well. The developer corrects the value and sends the request again.